Anything short of a clear yes halts the process for an Anthropic staff member preparing a new entry for anthropics/claude-code-playground. A single item with an uncertain answer means that the author must stop and ask, and do so before any pull request is opened. The items in question, all of which have to be worked through as the second of four steps, are kept in the file `_template/PREFLIGHT.md`.